**Q: So calling `startVideo()` in the Zoom Video SDK should be all it takes for my own camera to show up in my React page, right?**

No, the Zoom plugin's React example (anthropics/knowledge-work-plugins repository) takes three more steps. After awaiting `stream.startVideo()`, it gets the local user's ID from `client.getCurrentUserInfo()`, calls `stream.attachVideo()` with that ID and `VideoQuality.Video_360P`, and appends the returned element to the video container.

```typescript
await stream.startVideo();
const currentUser = client!.getCurrentUserInfo();
const element = await stream.attachVideo(currentUser.userId, VideoQuality.Video_360P);
videoContainerRef.current?.appendChild(element);
```

This code sits in an effect that returns early until `stream`, the media stream obtained after joining, exists. For exiting the session, the same component renders a Leave button whose click handler calls `client.leave()`:

```typescript
<button onClick={() => client?.leave()}>Leave</button>
```